**Q: Am I limited to the MCP servers other people have published? I'd love for Claude Code to turn our PDFs and Word files into markdown, and I'm happy to write something myself.**

You aren't limited to published servers. Claude Code can connect to a custom MCP (Model Context Protocol) server that you build, and such a server can add entirely new capabilities. Your case is a good fit: a custom server can provide a document conversion tool, such as one named `document_path_to_markdown`, that lets Claude read PDF and Word documents and convert them to markdown format. Stop any running Claude Code session, register the server with `claude mcp add` (a name plus the command that starts it), and restart Claude Code.